**Calling a protected MCP server over HTTP**

To reach a restricted Model Context Protocol (MCP) server, a client sends a JSON-RPC body by HTTP POST with an access token attached. In the example below, for protocol version 2026-07-28, the client accepts either `application/json` or `text/event-stream`, states the version in `MCP-Protocol-Version`, and identifies itself as `ExampleClient` 1.0.0 under `_meta` keys prefixed `io.modelcontextprotocol/`. The operation being called is named in `Mcp-Method`, here `tools/list`.

```http
POST /mcp HTTP/1.1
Host: mcp.example.com
Authorization: Bearer eyJhbGciOiJIUzI1NiIs...
Content-Type: application/json
Accept: application/json, text/event-stream
MCP-Protocol-Version: 2026-07-28
Mcp-Method: tools/list

{"jsonrpc": "2.0", "id": 1, "method": "tools/list", "params": {"_meta": {"io.modelcontextprotocol/protocolVersion": "2026-07-28", "io.modelcontextprotocol/clientInfo": {"name": "ExampleClient", "version": "1.0.0"}, "io.modelcontextprotocol/clientCapabilities": {}}}}
```